**Postman plugin for Claude**

The Postman plugin is listed in the Claude plugin marketplace on claude.com, and it lets a user work with Postman from their agent. Its listing names six kinds of work: bootstrapping a repository's Postman setup, mocking an API before it is implemented, running collection and governance checks in CI, monitoring a live endpoint, deploying and debugging Postman Flows, and publishing generated API documentation. The marketplace page offers an "Add to Claude" link for the plugin.